`{"type": "discovery"}` is a value for the `jwks` field of a federation issuer (`fdis_...`), the Workload Identity Federation resource that registers an OIDC identity provider with a Claude Platform organization. The `jwks` field is a discriminated union: its `type` key selects the variant, and the variant controls how Anthropic fetches the provider's signing keys. The `discovery` variant is for providers that serve `/.well-known/openid-configuration` at the issuer URL.

```json
{"type": "discovery"}
```